Before touching the cluster, a developer at a ticketing company wants to see exactly which containers an update to Claude's link to the seating system would run. For a Claude Enterprise MCP tunnel installed with Helm, the preparation step gives that preview. From the directory that holds `values.yaml`, she renders the chart with the version and digest that she already verified with cosign:

```bash
helm template mcp-tunnel \
  oci://us-docker.pkg.dev/anthropic-public-registry/charts/tunnel:<chart-version>@<chart-digest> \
  -n mcp-tunnel \
  -f values.yaml > rendered.yaml
```

An install with another name uses it in place of `mcp-tunnel`. She then reads every `image` in `rendered.yaml` and continues only if each has a digest that she verified or built for this release. She also confirms that the named install isn't a research preview install of chart 2, which chart 3 must not be deployed over.